**Q: I'm a bit cautious about creating things in our admin API. My understanding is that a freshly created Claude Tag Bundle doesn't give Claude access to anything yet. Correct?**

Correct. Create Bundle in Anthropic's beta Organization API makes a new Bundle that grants nothing and is not attached to anything:

```
POST /v1/organizations/claude_tag/bundles
```

A Bundle can hold Plugins, GitHub repositories, credentials and domains, and separate endpoints such as Update Bundle Plugins and Update Bundle Repositories change what it holds. There is a ceiling on creation to plan for: if the organization already has 400 or more Bundles, the Create Bundle request returns 400.